When an organization wants to run a test against one of its telemetry destinations, the request is a POST to /v1/organizations/telemetry_destinations/{destination_id}/test. The answer has its own type, `BetaTelemetryDestinationTestResponse`, which is distinct from the `BetaTelemetryDestination` that retrieving a destination returns. In Anthropic's TypeScript SDK this beta operation takes the destination ID as its leading argument and is called `client.beta.organization.telemetryDestinations.test`.

```ts
client.beta.organization.telemetryDestinations.test(destinationID, { ...params })
// -> BetaTelemetryDestinationTestResponse
```